The general counsel of a logistics firm has house rules for confidentiality agreements, and he wants automated screening to follow those rules instead of generic ones.

The triage-nda skill, part of the Legal plugin in Anthropic's knowledge-work-plugins repository, provides for this through an NDA playbook, a set of screening criteria for non-disclosure agreements. Before screening, the skill tells Claude to look for those criteria in local settings, for example a file named `legal.local.md`.

The playbook should define five things: mutual vs. unilateral requirements, acceptable term lengths, required carveouts, prohibited provisions, and organization-specific requirements. Carveouts are exceptions to confidentiality, such as information that is already public.

He writes his firm's position on each of the five into `legal.local.md`. Without a configured playbook, the skill has Claude fall back on market-standard defaults and say so.